An agent on Claude Sonnet 5.6 has two custom tools: one replies within seconds, the other kicks off a build lasting minutes. For the quick one, return an ordinary tool result, since deferring it would usually add one more request and response to the exchange. For the build, report the call as running right away and send what it produced once it completes. The second treatment is what the Messages API offers, on select models, under the name async tools.